**The Close Packet in Anthropic's Small-Business Plugin**

Anthropic's small-business plugin, kept in the GitHub repository anthropics/knowledge-work-plugins, includes a skill called month-end-prep. A reference file for that skill, the Close Packet Format Reference, specifies the deliverable known as the close packet. The packet consists of two files: an xlsx workbook and a one-page PDF summary.

Both filenames carry the year and month in ISO 8601 form, `YYYY-MM`. For March 2024 the pair looks like this:

```
close-packet-2024-03.xlsx
close-packet-2024-03-summary.pdf
```

The files are saved to the Desktop by default. When the user specifies a preferred path, that path is used instead.

The workbook has three standard sheets. P&L (profit and loss) comes first, Reconciliation second and Action Items third. A fourth sheet, Payroll, is added only when a payroll connector is connected.

The PDF runs top to bottom on a single page. It opens with the business name and "Close Packet — [Month Year]". Key Figures follow: Revenue, Gross Margin and Net Income, plus a Payroll line with the number of runs, again only when a payroll connector is connected. Next comes the P&L Summary, a plain-English narrative of 150–250 words. The Action Items block counts items needing attention, missing receipts and open flags, or reads "Books are clean — no open items." when all is clear. The footer is "Prepared [Date] · Powered by Claude".

Key figures use the business's own currency code. The page is set in a clean sans-serif font, Helvetica or an equivalent, with margins of at least 0.75 in on all sides so that it prints cleanly. No logo is required.